An agent that should run at regular times, for example every night, needs something to start each session on schedule. Developers using Claude Managed Agents can leave that job to the platform instead of operating their own scheduler. The feature that runs sessions on a cron schedule is called scheduled deployments, and it has been supported since June 9, 2026.